Web domain restrictions let a developer set `allowed_domains` or `blocked_domains` on Claude's `web_search` and `web_fetch` tools. On Claude Models on Google Cloud (Google managed) and on Microsoft Foundry, the feature is Available through the Messages API for all models. Managed Agents is not listed as a supported API for the feature on either of these two platforms.